**Q: Sonnet 4.5 has served us fine in Claude Code on Claude Platform on AWS. Can we just leave it in our config?**

No. Sonnet 4.5 has retired on Claude Platform on AWS, and also on Google Cloud's Agent Platform, Microsoft Foundry and Claude Models on Google Cloud (Anthropic managed). Requests to Sonnet 4.5 on these platforms fail, and that includes Claude Code's background tasks.

Whichever Claude Code version you run, replace Sonnet 4.5 wherever your configuration names it. Places to check include:

- the `ANTHROPIC_DEFAULT_SONNET_MODEL` environment variable
- the `ANTHROPIC_MODEL` environment variable
- the `--model` flag
- the `availableModels` allowlist of permitted models